When several places in Slack should get the same connectors, repositories, domains, plugins, and instructions, an admin of Claude Tag (Claude in Slack channels, on Team and Enterprise plans) can group those items under one name and add the group to each place. That named set is called a bundle. To manage these sets, go to `claude.ai/admin-settings/claude-tag`, find **Claude's access**, and select the **Bundles** tab.